Before it initializes the chat controller or sends anything, the Zoom plugin's Windows example for Zoom Meeting SDK chat implements a listener for chat events. Five overridden callbacks cover messages and status: `onChatMsgNotification`, `onChatStatusChangedNotification`, `onChatMsgDeleteNotification`, `onChatMessageEditNotification` and `onShareMeetingChatStatusChanged`. Three more cover files: `onFileSendStart`, `onFileReceived` and `onFileTransferProgress`. All eight come from the base interface that the listener class inherits, `ZOOMSDK::IMeetingChatCtrlEvent`:

```cpp
class MeetingChatEventListener : public ZOOMSDK::IMeetingChatCtrlEvent
```